**When the command name won't come to mind**

Graham runs a two-person furniture workshop and updates his shop's website only every few months. Between updates he forgets the exact instructions he typed last time. He would like to just say what he wants in ordinary words and have the site published or its records checked.

The Vercel plugin for Claude Code allows that. It has slash commands, which are short instructions beginning with a slash, such as `/deploy` and `/vercel-logs`. It can also be triggered with natural-language requests. To publish, Graham can tell Claude Code:

```
deploy my app to Vercel
```

To look into a release afterward, he can say:

```
check my deployment logs
```

These phrases trigger the plugin's capabilities, so both routes are open to him. The `/deploy` command pushes an application to production, and `/vercel-logs` fetches and analyzes deployment logs.